**Dropping `offline_access` from the OIDC scope request in Claude Desktop**

Claude Desktop can send its Vertex workforce OIDC (OpenID Connect) scope request without the `offline_access` scope. The true-or-false option for this first appeared on 2026-06-30, in version v1.17377.1. A local configuration file or a bootstrap remote configuration sets it with this JSON:

```json
{ "inference": { "credential": { "oidc": { "omitOfflineAccess": true } } } }
```

With device management (MDM, by plist or registry), it is a subfield of the `inferenceVertexWorkforceOidc` key, written in full as `inferenceVertexWorkforceOidc.omitOfflineAccess`.